A refused stream in the Claude API, known as a streaming refusal, is one that a safety classifier halted for a possible policy violation. It closes exactly as an ordinary stream does and sends no error event. The stop reason, which explains why the response ended, is delivered only at the end of the stream. Detection therefore belongs in the code that runs when the stream finishes, where the handler reads the stop reason and, in the Messages API, looks for `"refusal"`.